Magic Patterns, as described by its own listing in the Claude marketplace, "is an AI agent specialized in frontend design." The description appears on the page for the Magic Patterns plugin at claude.com/marketplace/plugins/magic-patterns. That plugin is the means by which Claude users can discuss and iterate on Magic Patterns designs directly from Claude.